**Q: `default matcher key: plugin` showed up when I validated a mod. Meaning?**

That note appears on a `hooks:` line in the output of `claude plugin validate`, the Claude Code command that shows what a mod can do without running it. A mod is a plugin that runs code inside Claude Code, and its `hooks:` lines list the events it receives. The note describes the hook printed just before it: that hook skips other mods' controls and drawings.

```text
  ❯ ./register.js hooks: session.start, tool.call, ui.render{component=Pane} (default matcher key: plugin)
```

Here the hook before the note is `ui.render{component=Pane}`, so that is the one that passes over what other mods draw.